Turning on verbose logging did nothing for the developer of a board-game rules explainer on Azure Kubernetes Service. Each sign-in to Claude still ends with `401` `authentication_error` and the message `Authentication failed`, and the response names no cause.

That response is opaque. When Workload Identity Federation rejects an exchange of a Microsoft Entra token for an Anthropic access token, the explanation is found in the Claude Console. The first step is to open the authentication history page, `platform.claude.com/keys/workload-identity?tab=history`, which shows the deny reason.

The second step is to decode the Entra-issued token and compare its claims with the configuration. The developer checks `iss` against the registered `issuer_url`, `aud` against the federation rule's `audience`, the token's lifetime against the issuer's `max_jwt_lifetime_seconds`, and whether the token carries every claim that the rule matches on.